`claude_organization_settings_updated`, and activities like it in the Claude Compliance API Activity Feed, record a change that someone saves to a setting. They do not cover defaults: when Anthropic changes a setting's default, the feed records no activity. For the value that a setting has right now, call the Get effective organization settings endpoint.